**`--post-session-hook-timeout-sec` on Claude Code self-hosted runners**

`--post-session-hook-timeout-sec` limits how long the `post-session` hook may run on a Claude Code self-hosted runner. Past the limit, the runner sends `SIGTERM` to the hook's whole process group and follows with `SIGKILL` two seconds later. Workers the hook forked, such as tar, rsync or git, therefore terminate with the wrapper shell instead of surviving as orphans. Supervision stops once the hook's stdio closes, so a worker that redirected its output to a file and outlives the `SIGTERM` stage is out of the runner's reach. Self-hosted environments are in public beta on Team and Enterprise plans.